**Does a password in the middle of a `key=value` string need quotes?**

*Mine is plain letters and digits with no spaces, and `sslmode` comes after it. Surely the upgraded self-hosted Claude Managed Agents server doesn't need it quoted?*

It does, because the rule depends on position. If another key follows `password` or `sslpassword` in a `key=value` connection string, put the password in single quotes, or the server won't start. This holds for an upgrade from any release.

```
password='k9x42' sslmode=<mode>
```

Should the password ever contain a quote or a backslash, escape each with a backslash. A password of `k9\x'42` is written like this:

```
password='k9\\x\'42' sslmode=<mode>
```